**Our team lives in Slack, Linear and Figma. Can Claude hook into those, or do I have to paste everything in by hand?**

Claude can connect to all three. Anthropic's November 20, 2025 article on the Claude apps lists connections to tools like Notion, Canva, Slack, Linear, Figma "and more," so those five names are examples rather than the whole list. According to Anthropic, the connections serve two purposes: Claude can pull in context from the tools, and it can take action directly. Anthropic presented these connections, along with mobile and Claude in Chrome, as ways Claude meets people where they are working.